`name`, `description` and `input_schema` are the three fields that define a tool inside the `tools` array of a Claude Messages API request. In the definition below, the tool is named `get_weather`, its description says that it gets a city's forecast, and its schema describes an object with one required string property, `city`.

```json
{
  "name": "get_weather",
  "description": "Get the weather forecast for a city.",
  "input_schema": {
    "type": "object",
    "properties": { "city": { "type": "string" } },
    "required": ["city"]
  }
}
```